`request-id`, a response header on Compliance API errors, belongs in your report to your Anthropic representative when any local session 503 recurs across runs. That covers the index, captured content, retention overrides and session tags conditions. The customer-managed encryption key case has a precondition: report the "Captured content" error only if it continues while the key is usable. For incidents affecting the whole service, check status.anthropic.com.